A river-gauge reporting tool happens to be hosted in AWS GovCloud (US), and its developer would like Claude Opus 5.6 on Amazon Bedrock to write the daily summaries. Borrowing a colleague's checklist from another AWS region, he plans to switch on 30-day storage of prompts and responses and start calling the model.

That checklist doesn't carry over. In AWS GovCloud (US), Claude Opus 5.6 is available only with zero data retention, so enabling retention is not the route to the model there. Access is also limited to customers who are eligible for Enterprise Frontier Safeguards. Eligibility is what counts: the customer doesn't set up Enterprise Frontier Safeguards to get this access.

His next step is a question rather than a configuration change. He asks his AWS account team whether his account can use Claude Opus 5.6 in AWS GovCloud (US).